While setting up a connection for his print shop, an owner notices that one of Zapier's tool descriptions tells the caller to check a list of enabled actions using a tool that is nowhere to be found. He asks whether something failed to install.

The Zapier reference in the build-connector skill of Anthropic's Small Business plugin explains the mismatch. Zapier's own tool descriptions sometimes mention an old name, `list_enabled_zapier_actions`, and that tool no longer exists. The one to use instead is `inspect_zapier_actions`, which inspects the currently enabled apps and actions and resolves the exact schema before an action is executed. When the old name turns up in a description, the skill directs Claude to call `inspect_zapier_actions` to see what is switched on for the print shop's app.